`fetch_kaia_meetings`, `emails_search` and `sequence_search_by_name` are the first three tools named in the Outreach plugin's listing in the Claude marketplace. The first fetches Kaia meetings, the second searches emails, and the third finds sequences by name. Among the plugin's 15 listed tools, each of these is the only one for its kind of Outreach data.